Marcus, a night-shift nurse, buys stocking stuffers in a panic every December and ends up with junk nobody uses. This year he has five relatives to shop for and only a few free afternoons. Claude fits this job well: he can describe each person in a line or two and ask for a shopping list. A useful description gives age, interests, habits and any limits, such as "Dad (67), likes golf and grilling, diabetic so no candy." From that, Claude produces a personalized list organized by recipient. The list names specific products and explains why each one suits that person, and it comes with a store-run strategy that keeps the number of trips down. Marcus should also mention that he wants things he can find locally this week.